`wait_20261101`, the wait tool of async tools on the Claude Messages API, belongs in `tools` from the conversation's very first request, and it stays in each later request that sends `tools`. The tool lets Claude (Claude Opus 4.8 and newer) pause until a slow call's result arrives. Introducing it midway counts as a change to `tools`. That change invalidates the prompt cache, and it can also affect thinking blocks from earlier in the conversation.

```json
{ "type": "wait_20261101", "name": "wait", "max_wait_seconds": 600 }
```